An operations lead on a trading desk watches junior staff assemble each analysis by hand: one request for a price, another for a curve, another for history, then a manual stitch. He wants a common task to take one step instead of several.

The LSEG Financial Analytics Plugin, a partner-built plugin in Anthropic's `anthropics/financial-services` repository, removes that stitching. LSEG exposes its financial analytics as MCP tools, each a separate call. The plugin packages those tools into 8 high-level workflows for common financial analysis tasks. Rather than calling tools one at a time, a user runs a single command, and that command orchestrates 4-5 tools into one cohesive analysis. For example, `/review-fi-portfolio` brings pricing, cashflows and scenario analysis together for a fixed income portfolio, and `/macro-rates` combines economic indicators, yield curves and swap spreads in a dashboard.